A fitness tracker company has an agent whose whole job is fixing failing tests in its own repository. Nothing in that job calls for looking things up online, so the developer wants browsing switched off.

In Claude Managed Agents (beta), the agent toolset, a group of tools attached to an agent, includes two web tools: `web_fetch` and `web_search`. Each has its own `enabled` switch. With the Go SDK, per-tool settings live in the `Configs` slice of `anthropic.BetaManagedAgentsAgentToolset20260401Params`, and each web tool gets a separate union entry:

```go
Configs: []anthropic.BetaManagedAgentsAgentToolConfigParamsUnion{
    {OfWebFetch: &anthropic.BetaManagedAgentsWebFetchToolConfigParams{Enabled: anthropic.Bool(false)}},
    {OfWebSearch: &anthropic.BetaManagedAgentsWebSearchToolConfigParams{Enabled: anthropic.Bool(false)}},
},
```

`OfWebFetch` selects the fetch tool and `OfWebSearch` the search tool. The `Enabled` value is wrapped with `anthropic.Bool`. Both entries are present because each one configures a single tool.